**Zoom Phone integration patterns in the Zoom plugin for Claude**

Anthropic's knowledge-work-plugins repository on GitHub contains a partner-built Zoom plugin, a Claude plugin for planning, building and debugging Zoom integrations. Its Zoom Phone skill keeps a short catalog of integration patterns in `partner-built/zoom-plugin/skills/phone/scenarios/high-level-scenarios.md`. The catalog has eight entries:

1. Smart Embed CRM softphone
2. Click-to-call from a lead table
3. SMS follow-up automation
4. Call disposition and notes pipeline
5. Real-time supervisor dashboard
6. Call history modernization
7. Call handling admin automation
8. Blended Phone + Contact Center journey

Three of these entries show how the patterns serve different people in the same organization.

The first serves the person on the call. A softphone is a phone that runs as software, and in this pattern Zoom Phone Smart Embed sits in the sidebar of a customer relationship management (CRM) application, where it places and receives calls. The integration then logs the outcome of each call back into the CRM records.

The fifth serves the supervisor. It relies on `phone.*` webhooks, which are notifications sent to an application when something happens, along with call events. From those two inputs the dashboard tracks active calls, misses, rejects and queue pressure.

The seventh serves the administrator. Zoom Phone call handling APIs are used to make routing consistent for business, closed and holiday periods, and the pattern applies that standard to three kinds of target: users, auto receptionists and call queues.